**Could someone sketch the whole Workload Identity Federation flow for a beginner? I need to explain to my team which parts we'd code ourselves.**

There are three stages. First, your identity provider (IdP) issues a signed JWT to the workload. Second, the Anthropic SDK trades that JWT for a short-lived Anthropic access token. Third, the SDK attaches the access token to every Claude API request.

Your team codes very little of this. The application constructs the client without an API key and calls the API as usual. Renewal is handled too: before the access token expires, the SDK runs the exchange again, so there is no refresh logic to write or schedule in application code.